Claude Tag is added per Slack channel, and admins decide which tools Claude can reach and read. They can confine sensitive connectors to a single private channel, or enable broader access for specific tools and resources. These settings for Anthropic's @Claude product can be adjusted at any time from the admin console.